Samir coaches a youth soccer league and built a forecast tool in Ruby. It passes along more forecast than he wants to read, and every kind of failure looks the same.

The `get_forecast` tool in the Model Context Protocol (MCP) weather tutorial, built on the Ruby MCP SDK, keeps only the next 5 forecast periods and has three distinct failure messages. They cover a location (points) lookup that yields no forecast URL, a detailed forecast that cannot be fetched, and an empty list of periods:

```ruby
return error_response("Unable to fetch forecast data for this location.") unless forecast_url

forecast_data = make_nws_request(forecast_url)
return error_response("Unable to fetch detailed forecast.") unless forecast_data.is_a?(Hash)

periods = (forecast_data.dig("properties", "periods") || []).first(5)
return error_response("No forecast periods available.") if periods.empty?
```

`make_nws_request` is the tutorial's helper that returns parsed National Weather Service JSON, or `nil`. `error_response(text)` returns `MCP::Tool::Response.new([{ type: "text", text: text }], error: true)`. The client receives it as a tool result marked as an error, so the model can see what went wrong.